After addressing every comment on his Model Context Protocol (MCP) proposal, Kwame thinks it is ready for formal review. The file is on his own branch, so he is tempted to change the word "Draft" in the header himself and push.

That edit belongs to someone else. Under SEP-1850, the MCP process proposal created 2025-11-20, only sponsors should modify the status field and the pull request labels of a SEP (an MCP proposal file). A sponsor is the Core Maintainer or Maintainer who champions the proposal, and initiating formal review by moving from `Draft` to `In-Review` is among the sponsor's responsibilities. Authors should request such changes through their sponsor.

Kwame leaves the `Status` line and labels untouched and asks his sponsor to advance the proposal. SEP-1850 has Final status and records the process as accepted, without later revisions.